A postdoc in a yeast genetics lab has found a published study whose raw sequencing reads she wants to reanalyze, and she needs those reads on her own disk.

The nextflow-development skill in Anthropic's bio-research plugin, kept in the knowledge-work-plugins repository on GitHub, includes a script for this job. Its `download` command takes a GEO study ID, the accession under which NCBI's GEO lists a study, and saves that study's FASTQ files, the raw sequencing data, to a directory of her choosing:

```bash
python scripts/sra_geo_fetch.py download <GEO_ID> -o <OUTPUT_DIR>
```

The files come from ENA rather than SRA. The skill's GEO/SRA acquisition guide gives the reason: ENA is faster than SRA. The output directory after `-o` is required, so for study GSE110004 she might write `-o ./fastq`.